**Claude bumped me off Opus 5.5 after one flagged message. I figured it would go back by itself on my next message, but it hasn't. How do I return?**

It doesn't revert by itself. After an automatic model switch away from Claude Opus 5.6, Opus 5.5, or Opus 5, where Claude re-runs a flagged request on a less capable model, the model picker remains on that less capable model for the rest of the conversation. You can select the Opus model again from the model picker at any time. Be aware that if your original request is still part of the conversation, the same safeguards may cause another fallback. Editing your previous message before you retry often helps.